A solo developer building a meal-planning app opens the Google Cloud console to set up Claude and sees it in more than one place. He isn't sure which entry leads where, or which dashboard he will use afterward.

Each entry belongs to a different offering.

The option labeled **Anthropic managed** is Claude Models on Google Cloud (Anthropic managed), where Anthropic operates the Claude API. Its management console is the Claude Console at `platform.claude.com`, and he opens it from the Google Cloud console.

The Claude models listed in Model Garden belong to Claude Models on Google Cloud (Google managed), where Google operates them as part of Agent Platform. That offering is managed in the Google Cloud console itself.

If he wants to do his management in the Google Cloud console, Model Garden is his starting point. Choosing the **Anthropic managed** option means managing the app's Claude usage in the Claude Console.